**Decision guide: where should an Asana task go, and which call puts it there?**

These choices draw on the Asana REST API reference in the asana-api skill of Anthropic's anthropics/claude-tag-plugins repository. Every field named below goes under `data` in the request body, and `gid` is Asana's string identifier for an object.

**If the project does not exist yet,** check `GET /projects` by `workspace` or `team` (the boolean `archived` parameter is available), then call `POST /projects` with `name`, `workspace` or `team`, `notes`, `public`, `color` and `default_view`. Later changes go through `PUT /projects/{project_gid}` with only the changed fields, and `DELETE /projects/{project_gid}` removes the project.

**If the section is missing,** list the current ones with `GET /projects/{project_gid}/sections`, which returns them in board/list order. `POST` to the same path with `name` and optional `insert_before`/`insert_after`. The path `/sections/{section_gid}` answers `GET`, renames with `PUT` and removes with `DELETE`.

**If the task is new,** `POST /tasks` requires one of `workspace`, `projects` or `parent`, and accepts `name`, `notes`/`html_notes`, `assignee`, `due_on`/`due_at`, `start_on`, `followers` and `custom_fields`.

**If an existing task should join a project,** use `POST /tasks/{task_gid}/addProject` with `project`, plus optional `section` and `insert_before`/`insert_after`. The `removeProject` action takes `project`, and `GET /tasks/{task_gid}/projects` shows the result.

**If it should move into a section,** use `POST /sections/{section_gid}/addTask` with `task` and optional `insert_before`/`insert_after`.

**If it needs a different parent or audience,** the POST actions on `/tasks/{task_gid}` are `setParent` (`parent`, optional positioning) and `addFollowers`/`removeFollowers` (`followers` as user gids).